One key, two servers, two habits: a public library's interlibrary-loan agent sends its catalog key in a header to the search host and in a JSON field to the orders host. The developer hopes to set the placement per host on a single Claude Managed Agents vault credential.

An `environment_variable` credential has two independent controls. `allowed_hosts`, inside `networking`, scopes which hosts a substituted request can target. `injection_location`, a sibling of `networking` shaped `{header: bool, body: bool}`, scopes which parts of the request get the real secret in place of the sandbox's placeholder. That one setting applies across all allowed hosts.

```json
"networking": {
  "type": "limited",
  "allowed_hosts": ["search.catalog.example", "orders.catalog.example"]
},
"injection_location": { "header": true, "body": true }
```

Enabling `body` for the orders host therefore enables it for the search host too. Shortening the host list changes nothing about placement.